After you delete the Secret that held an MCP tunnel's setup token in Claude Enterprise, your Helm values still refer to something that no longer exists. Should that reference be removed before the next upgrade? No: a missing Secret doesn't stop later upgrades or syncs, so the install's `certificates.setupTokenSecret` value stays where it is. This applies to Helm installs only, as Docker Compose skips the Secret. Remember that the token remains usable until an Owner revokes it on the tunnel's page or it expires.